How a Zoom Meeting SDK failure shows up suggests its cause. Loading trouble that comes and goes points to cross-origin isolation or a browser extension getting in the way. A join that is rejected fast points to the signature, which has either expired or carries a mismatched payload. These pairings come from the Fast Decision Tree, step 7 of the Meeting SDK preflight runbook in the partner-built Zoom plugin of Anthropic's knowledge-work-plugins repository.